**`docker compose logs tunnel-client` piped to `grep`**

This pipeline reports whether Anthropic accepted the connect token of a Claude Enterprise MCP tunnel that runs on Docker Compose:

```bash
docker compose logs tunnel-client | grep -E "relay authenticated|at capacity"
```

Run it in the install's deployment directory. It reads the tunnel client's log and keeps the lines that match either string. The expected output consists of `relay authenticated` lines listing your route names, without any `at capacity` line among the results.